**`ANTHROPIC_ENVIRONMENT_KEY` applies to the Claude API path**

`ANTHROPIC_ENVIRONMENT_KEY` holds the environment key that you generate in the Claude Console so that a worker can authenticate to its queue in Claude Managed Agents (beta) self-hosted sandboxes. The worker is the process on your infrastructure that runs the agent's tool calls. Such a key does not work on Claude Platform on AWS or on Claude Models on Google Cloud (Anthropic managed). A worker on either of those platforms authenticates with that platform's own credentials.